**Turning PDF pages into pictures for Claude**

Priya builds tooling for an investment newsletter. She has decided to show Claude her reports as pictures of pages, but she needs the Python that gets from a PDF file to an image object.

The `pdf_to_base64_pngs` function in the Claude Cookbook recipe "Using Haiku as a sub-agent" does this before sending pages to Claude Haiku 5.5. It uses PyMuPDF, imported as `fitz`, together with PIL:

```python
import fitz
from PIL import Image

doc = fitz.open(pdf_path)
for page_num in range(doc.page_count):
    page = doc.load_page(page_num)
    pix = page.get_pixmap(matrix=fitz.Matrix(300 / 72, 300 / 72))
    image = Image.frombytes("RGB", [pix.width, pix.height], pix.samples)
doc.close()
```

`fitz.open` opens the file at `pdf_path`, `load_page` loads one page, and `get_pixmap` renders it. `Image.frombytes` converts that pixmap into an RGB PIL image, which the function then resizes if needed and encodes.